A vendor sells a contract-search agent that customers deploy on different clouds. Its live status line works on the Claude API, and the next customer will call Claude through Amazon Bedrock (bedrock-runtime).

The status line uses progress updates, the short notes Claude writes between tool calls, shown by setting `thinking.display` to `"updates"` on a supported model such as Claude Opus 5.6. They are in beta on the Claude API, Amazon Bedrock, Amazon Bedrock (bedrock-runtime), Claude Platform on AWS, Claude Models on Google Cloud (both Anthropic managed and Google managed) and Microsoft Foundry.

For Amazon Bedrock (bedrock-runtime), the `thinking-display-updates-2026-08-18` beta goes in the `anthropic_beta` array of the request body. The relevant fields look like this:

```json
{
  "anthropic_beta": ["thinking-display-updates-2026-08-18"],
  "thinking": {"type": "adaptive", "display": "updates"}
}
```

The beta must accompany each request.